**I have three `create` call sites in my message thread code, and their settings have drifted apart. Does that matter?**

It matters for the threaded ones. With message threads on the Claude Messages API (beta `message-threads-2026-08-12`), a continue request that you send by hand must use the same fixed fields as the create request that opened the thread. A sound Python pattern passes `model="claude-opus-5-6"`, `max_tokens=16000` and top-level `cache_control={"type": "ephemeral"}` identically on all three calls: create, continue, and the fallback without `thread`. Defining them once prevents drift. `system` and `tools` stay out of the shared set, because either one on a continue request is a 400.

```python
COMMON = dict(model="claude-opus-5-6", max_tokens=16000, cache_control={"type": "ephemeral"})

reply = client.beta.messages.create(
    **COMMON, messages=new_messages,
    thread={"type": "continue", "previous_message_id": previous_id},
    betas=["message-threads-2026-08-12"],
)
```